A regional sales director has a pipeline review on Monday. She already does much of her writing in Claude, and she wants to know which deals look shaky, what buyers have pushed back on, and who is involved on the customer side. Her company keeps its revenue data in Gong, and she would like to put those questions from within her Claude work.

The Gong plugin, listed in the Claude marketplace, is aimed at this need. It brings revenue insights from Gong AI OS data into Claude workflows. According to its listing, the plugin helps teams ask questions and generate briefs, and it surfaces risks, objections, next steps and stakeholder context. Those last four items match what the director is after: shaky deals fall under risks, buyer pushback under objections, and the people involved under stakeholder context, with next steps covering what should follow the review.